A product manager named Kwame wants his company's assistant to let people browse their documents, choose one, and have its text included in the chat. His engineers ask for a working example of that flow to model theirs on.

The "Add from Google Drive" feature in Claude's web interface demonstrates it. The application fetches a list of available documents and displays them in the UI. It then injects the selected document's content into the chat context. This is the pattern of resources in MCP (Model Context Protocol), the primitive that application code controls. Kwame's team can follow the same three steps with resources on their own MCP server: fetch the list, show it, and inject the chosen content.